The logs of a festival-scheduling agent show an empty column where the planning model's suggestions should appear. Its parser was borrowed from an older Messages API project and scans for blocks named `advisor_tool_result`, but this agent runs on Claude Managed Agents.

The two products deliver advice differently. An advisor (beta on both) is a higher-intelligence model that the working model consults for guidance. With the Messages API tool, type `advisor_20260301`, the guidance arrives as `advisor_tool_result` blocks in the response. In Managed Agents, the advisor is enabled in the agent's `multiagent` block:

```
"advisor": {"type": "enabled", "model": ...}
```

There, when the session's primary thread consults it mid-turn, the advice is delivered as thread events on the session's event stream. The developer fixes the log by reading those thread events instead of searching for result blocks.